A chart screenshot and a PDF report can both be uploaded with `client.files().upload(...)` in the Anthropic Rust SDK, but a message to Claude refers to them with different block types. The report, being a document, is referenced through `DocumentBlockParam::from_file_id`. The screenshot is an image, so Rust code that points to it by its Files API ID calls `ImageBlockParam::from_file_id` instead.